**The `docker run` command for the Computer-Use Demo**

The claude-quickstarts CLAUDE.md gives this command for running the Computer-Use Demo container:

```bash
docker run -e ANTHROPIC_API_KEY=$ANTHROPIC_API_KEY -v $(pwd)/computer_use_demo:/home/computeruse/computer_use_demo/ -v $HOME/.anthropic:/home/computeruse/.anthropic -p 5900:5900 -p 8501:8501 -p 6080:6080 -p 8080:8080 -it computer-use-demo:local
```

It passes `ANTHROPIC_API_KEY` into the container, mounts the `computer_use_demo` source directory and the `$HOME/.anthropic` directory under `/home/computeruse`, and exposes four ports: 5900, 8501, 6080 and 8080. The image it starts is `computer-use-demo:local`.